Suppose a company approves exactly three plugin marketplaces for Claude Code: two GitHub repositories, one of which must stay on the `v2.0` ref, and one `marketplace.json` file served from a URL. Each repository becomes a `github` object with a `repo` field, the pin is a `ref` field, and the hosted file becomes a `url` object. All three go in the `strictKnownMarketplaces` array of `managed-settings.json`:

```json
{
  "strictKnownMarketplaces": [
    { "source": "github", "repo": "acme-corp/approved-plugins" },
    { "source": "github", "repo": "acme-corp/security-tools", "ref": "v2.0" },
    { "source": "url", "url": "https://plugins.example.com/marketplace.json" }
  ]
}
```